For the first version of a garden-design suggestion tool on Lambda, its developer wants to click through the Claude connection and see each step. She worries that doing so means relearning everything when the team later automates it.

The values are the same either way. Workload Identity Federation for AWS needs three Anthropic resources: a federation issuer for the account's STS issuer URL, a service account, and a federation rule that maps matching tokens to it. They can be entered in a Claude Console wizard or sent to the Admin API.

For the wizard, she opens the Workload identity page at `platform.claude.com/keys/workload-identity`, clicks **Connect workload**, and selects the **AWS** tile. It walks through registering the issuer, creating the service account, and creating the rule, and it creates those resources for her. She needs permission to create all three in her Anthropic organization.